**Who decides whether 0.3 seconds faster is "really" faster, and when can a weak config be cut early? I'd like to avoid arguing about it after the runs.**

Both are fixed in writing under rule 4 of a measured latency search, before any Claude API configurations are compared on the eval. The rule names the test that determines whether two configurations differ in seconds. It also covers the quick first pass over the configurations, with two settings: the subset of tasks that pass runs on, and the margin below the quality bar at which a configuration is dropped. An example margin is the quality noise (measured from the doubled baseline run) plus a few points.